**Which copy of `ca.key` stays after MCP tunnel setup?**

Bringing your own CA to a Claude Enterprise MCP tunnel on Docker Compose leaves two copies of the key. The one in the directory where you created the CA goes to your secrets manager; for a reused CA, delete the working copy. The one inside the deployment must remain for setup to read. It got there with `ca.crt` before you ran `docker compose run --rm -T setup`, as mode 0400 files in a mode 0700 directory, all owned by 65532:65532. That directory is `data/own-ca`, and this line in `docker-compose.yaml`, which takes the place of `--register-ca`, points setup to it:

```yaml
      - --ca-dir=/data/own-ca
```